**Process Street integration: tool count and scope**

The Process Street integration for Claude lists 24 tools on its Claude marketplace page. They cover workflows, workflow runs, tasks, data sets, form fields, approvals and users. Grouped by subject, seven concern workflows and workflow runs, six concern tasks, five concern data sets and four concern form fields. The remaining two are `listApprovals` and `listUsers`, one for approvals and one for users.